**Q: I got the Claude Cookbook's scheduled repository reviewer working in the notebook, which was fun! Do I now have to rewrite it all as a script before I can put it on cron?**

No rewrite is needed. The same runner ships beside the notebook as `scheduled_review.py`, the companion script to deploy when you put the reviewer on a schedule. Built on the Claude Agent SDK for Python, it installs the same hook that denies reads outside the repository. It also adds a `disallowed_tools` rule blocking the Read tool on the service directory, where the env and session files live.

You run the scheduler yourself. Reads still follow the job user's own file access, so run the deployment steps under a user whose access is limited to what the review needs.